`details.plugin_version_id` identifies the version that was stored when Create a version returns `registration_pending` in the Claude Plugins API. That error means the files were saved but their skills were not fully registered with claude.ai. Send the same request again to rerun registration, first waiting for the time in `retry-after` if the response has that header. The resend goes ahead even when this first response has `x-should-retry: false` or the stored version's scan is still `processing`.